A customs-brokerage platform has a settings screen where clients choose a Claude model and a Microsoft Foundry offering for a shipment-paperwork assistant. Its "condense this case" button asks Claude to summarize the chat and carry on from the summary, and the developer needs to grey it out for unlisted combinations.

That button maps to on-demand compaction, a Messages API beta enabled by the `compact-2026-09-04` beta header and the `compaction` parameter. Ten models have it on Microsoft Foundry (hosted on Anthropic) yet are not listed on Microsoft Foundry (hosted on Azure):

- Claude Fable 5.2, Claude Fable 5.1, Claude Fable 5
- Claude Mythos 5.2, Claude Mythos 5.1, Claude Mythos 5
- Claude Opus 5.6, Claude Opus 4.7, Claude Opus 4.6
- Claude Sonnet 4.6

For any of these ten, the screen should enable the button on the Anthropic-hosted offering and disable it on the Azure-hosted one.